Agent memories on Amazon Bedrock are held in a named container called a `memory_store`, which gets attached to a session via `resources[]`. Teams that want to define such a container as code can use the public beta Anthropic Terraform provider (`anthropics/anthropic`). The resource type that manages one of these Bedrock stores is `anthropic_beta_bedrock_memory_store`.